**Getting a second perspective on work done in Claude Code**

After Claude Code finishes a change, a user may want it examined by something other than the agent that wrote it. Claude is able to start a new subagent for this job, meaning another agent that comes to the material fresh. The review is not limited to programs, since other work products can be handed over too. This capability ships as part of Claude Code and is called adversarial review.